`agent_toolset_20260401` is the built-in toolset of Claude Managed Agents (beta `managed-agents-2026-04-01`), and it can share an agent's `tools` array with custom tools on `POST /v1/agents`. The toolset takes its permission policy under `default_config.permission_policy` and switches single tools on or off through `configs` entries. A custom tool states `permission_policy` directly on its definition. With the `auto` policy, a call can pause for your approval.

```json
"tools": [
  {
    "type": "agent_toolset_20260401",
    "default_config": { "permission_policy": { "type": "auto" } },
    "configs": [
      { "name": "web_fetch", "enabled": false },
      { "name": "web_search", "enabled": false }
    ]
  },
  {
    "type": "custom",
    "name": "run_linter",
    "description": "Run the project linter on a file",
    "input_schema": {
      "type": "object",
      "properties": {
        "file_path": { "type": "string", "description": "Path to lint" }
      },
      "required": ["file_path"]
    },
    "permission_policy": { "type": "auto" }
  }
]
```